Code execution and the text editor are the two Claude API tools whose versions may have to change when code written for Claude Haiku 3.5 or Claude Haiku 3 moves to Claude Haiku 5.5.

| Tool | Move to |
|---|---|
| Code execution | `code_execution_20250825` or later, replacing the Python-only `code_execution_20250522` |
| Text editor | `text_editor_20250728` |

Each upgrade applies only if the application uses that tool. The newer text editor version lacks the `undo_edit` command.